# Spec: chat alert template for `external_storage.failed`

**Purpose.** Post a message to the team channel when our endpoint for organization webhooks (beta, Claude API) reports that a customer-owned storage bucket, called External Storage in the Admin API, failed Anthropic's daily check. The organization must have organization webhooks turned on, or no such events arrive.

**Formatter (TypeScript).**

```typescript
function formatAlert(event: {
  created_at: string;
  data: { type: string; id: string; organization_id: string };
}): string {
  return `${event.data.type}: bucket ${event.data.id} ` +
    `(first send attempt ${event.created_at})`;
}
```

**Field rules**

- Show `data.id`, which begins with `estrg_`. It is the only pointer to the bucket.
- Label `created_at` as the first send attempt. It doesn't tell us when the check ran.
- Leave out "cause" and "workspaces" slots, because the payload has neither.

**Filtering.** Don't suppress alerts for buckets in the `draining` status. Workspaces have stopped using those buckets, yet the daily check still covers them, so they can emit both `external_storage.failed` and `external_storage.recovered`.

**Acceptance testing.** Feed the formatter a hand-written payload with `type` set to `event`, a `whe_` ID, a timestamp such as `2026-12-02T06:41:19.305127Z`, and the three `data` fields. Anthropic provides no test event: the daily check is the only trigger for storage events. The same holds for `external_key.*` events about customer-managed encryption keys, which begin only with a real refusal from our key management service.

**Known limitation.** A silent channel doesn't prove health. If the default workspace's encryption key encrypts this endpoint's name, description, or signing secret and that key fails, we might miss every event until it works again. That includes storage events and the key's own `external_key.failed`.